"Verify the release" is the first step in upgrading an MCP tunnel in Claude Enterprise, and it gates all the rest: no file of the install changes until the new release passes. Passing means that the Helm chart, the `tunnel-gateway` image and the `tunnel-client` image have all verified with cosign. The operator then deploys by the digests that were just verified. An organization that uses a private registry copies the release into it.